**Our issuer URL is going from HTTP to HTTPS because we're upgrading self-hosted Claude Managed Agents from 0.17.0. Besides the server config, where else might the old URL be hiding?**

Look in any rule in your other services that matches on the issuer's URL. Add the HTTPS URL to each of them before you switch the provider over. A deny rule that you miss silently stops applying. Check these four places:

* The rules and grants in your own authorization service
* Rules on the `actor_iss` claim of agent tokens
* Rules on headers that you fill with `from: creator_issuer`
* Rules on `principal.issuer` in callback requests for short-lived tokens

The move to HTTPS is required when upgrading from 0.17.0 or earlier, unless the issuer is the quickstart's mock sign-in provider.